**Q: We've been sitting on ClaudeForFoundationModels 0.1.4 for months. I told my lead that going to 0.2.0 just adds a few models and can't break anything. Was I wrong?**

Yes. Version 0.2.0 of ClaudeForFoundationModels (the anthropics/ClaudeForFoundationModels repository), released on 2026-09-09, included a change that its changelog marked as breaking. The change had two parts. The project adopted Xcode 27 beta 5, and it began replaying assistant turns, meaning Claude's earlier replies in a conversation, as the API sent them. The same change closed issue #23.

New models were part of the release as well: 0.2.0 added `claude-fable-5` and `claude-fable-5-1`, along with server-side fallbacks and attribution of requests to a user profile. Plan the upgrade around the Xcode version and the replay behavior.